**Q: My understanding is that the Claude for Manufacturing dashboards are private by default and that each morning run updates the same page. Correct?**

Correct on both counts. Run as the morning pulse, the `daily-production-report` skill publishes one Operations Command Center dashboard per site to your Claude artifact store on the first run and updates that same page every run after. It shows today's numbers plus 14- and 30-day trends built from the days it has stored. The nonconformance report (NCR) and 8D corrective action skills keep a Quality Register dashboard the same way, listing every open corrective action with customer notification clocks first. Both dashboards are private until you share them, and a run says "updated" only when the publish actually returned.